**Since Claude Opus 4.8 handles Claude Opus 4.7 prompts well, I can skip retesting our brand-voice prompt for blog posts. Correct?**

Retest it. Claude Opus 4.8 does perform well on existing Claude Opus 4.7 prompts without changes, but prose style on long-form writing might shift with any new model. A product that relies on a specific voice should re-evaluate its style prompts against the new baseline.

For Claude Opus 4.8, that baseline tends toward a direct, opinionated style. It uses minimal validation-forward phrasing, meaning wording that leads with affirming the reader, and it uses emoji sparingly. Generate a few posts with your current prompt, compare them with the voice you want, and adjust the style instructions where they differ.